**Q: I set up the AI Governance plugin a while back and only need to tweak one setting. Do I have to sit through the whole interview again?**

No. The AI Governance plugin (`ai-governance-legal`), published in Anthropic's GitHub repository anthropics/claude-for-legal, includes a `customize` skill for this case. You invoke it like so:

```
/ai-governance-legal:customize
```

It guides you through changing one thing in your AI governance practice profile, the stored record of your team's positions that the plugin works from. A risk posture, an escalation contact, a playbook position, a jurisdiction or an output format can each be adjusted this way. You skip a repeat of the cold-start interview, which is the plugin's first-run setup, and you avoid editing YAML by hand.